For an embroidery shop's pattern-conversion agent, each job runs in a throwaway container on the shop's server. The Python developer has drafted two helper functions, one that gathers IDs and secrets to pass along and one that filters out jobs that are not agent sessions.

Both helpers duplicate what the SDK does for self-hosted sandboxes in Claude Managed Agents. Inside a container started by `ant beta:worker poll --on-work`, `EnvironmentWorker.handle_item()` works with no arguments. It takes IDs from `ANTHROPIC_WORK_ID`, `ANTHROPIC_ENVIRONMENT_ID` and `ANTHROPIC_SESSION_ID`, and the per-session secret from `ANTHROPIC_WORK_SECRET`. The key comes from the worker's own `environment_key` and then from `ANTHROPIC_ENVIRONMENT_KEY`.

The filter is redundant as well, since `handle_item()` ignores any non-session work item and force-stops it on its own. The method services one item that was already claimed and does no polling.